Firmware engineers building a voice-note summarizer for a handheld recorder call the Claude API over plain HTTP, without an SDK. Their first draft resends anything that comes back as a 500.

A 500 `api_error` is an unexpected error internal to Anthropic's systems, and it isn't always one to resend. The response's `x-should-retry` header comes first: when its value is `false`, don't retry. The SDKs follow that header themselves. Code without an SDK has to follow it and `retry-after` on its own, with backoff and a retry limit.

The team also logs the `request_id` field from the JSON error body, since support needs the request ID if the error persists. One more check is the error type. A 500 whose type is `timeout_error` is a timeout, and for long-running Messages API requests the answer there is the streaming Messages API.